**Conversation history in a Claude Managed Agents session**

A session in Claude Managed Agents (beta) keeps its conversation history until you delete the session. Going idle doesn't remove the history, so a session that you resume with a `user.message` event still has it. Conversation history follows a different rule from sandbox state, meaning the files and installed tools in the agent's sandbox, which is preserved for only 30 days after the sandbox is created.